How can a help desk team tell which article Claude relied on for a given reply? Have the prompt request a label for the entry alongside the reply text. In Anthropic's retrieval-grounded IT support example, where Claude works from a fixed knowledge base, the answer on remote access came back in this form (reply text shortened to `...`):

```text
<response>
  <kb_entry>2: Connect to VPN</kb_entry>
  <answer>...</answer>
</response>
```

The label appeared because the prompt's template reserved a tag for the entry used, `<kb_entry>`, next to `<answer>` and inside `<response>`.